`OTEL_LOG_MANAGED_SETTINGS=1` adds the redacted `managed_settings.settings` attribute and the `managed_settings.resolved_sha256` digest to Claude Code's `claude_code.managed_settings_resolved` OpenTelemetry event (v2.1.274 or later). Without it, the event has the managed sources and the policy helper's state but not the settings themselves. Set the variable in the `env` block of managed settings, user settings or `--settings`, or in the environment you launch Claude Code with:

```bash
export OTEL_LOG_MANAGED_SETTINGS=1
claude
```

A value in project or local settings has no effect, because a cloned repository can write those.